**`schema_compilation_rate_limit_exceeded`**

`schema_compilation_rate_limit_exceeded` is an error code that can accompany a 429 from the Claude API. It relates to structured outputs, where the API compiles JSON output schemas. The code means your organization has used up its share of the time available for that compilation. Two responses are available: retry later, or send fewer different schemas.